**Two support agents working side by side**

Consider two sessions handling different tickets at once. Session A writes a draft to disk with a file tool, and session B has no such file, because their filesystem state is separate. If both attach the same memory store, though, that store is common to the two of them. The separation of files comes from the Claude Managed Agents (beta) cloud environment, which gives every session an isolated Linux container of its own.